**Q: I administer Claude Code for our team. When someone runs `claude --safe-mode`, which pieces that we push out get switched off?**

Two groups of managed configuration are turned off in safe mode. The first is managed skills, managed `CLAUDE.md` files, and managed MCP servers. The second is the skills, agents, commands, and MCP servers contained in force-enabled plugins.

So a developer who can't find an organization-provided MCP server or skill in a safe-mode session is seeing normal behavior. Not everything managed goes away, though. The policy in managed settings stays on, for example, along with the command, HTTP, prompt, and agent hooks set in managed settings.